A town-council minutes explorer shows a progress bar as clerks add documents, marking it full at 750,000 words. The number came from an old rule of thumb, and since the tool moved to Claude Opus 5, uploads run out of room well before the bar fills.

The cause is the tokenizer, which splits text into the tokens that a context window is measured in. The current Claude tokenizer, introduced with Claude Opus 4.7, fits fewer words per token than the earlier one. On it, 1M tokens is roughly 555k words or 2.5M Unicode characters, whereas models before it fit about 750k words in 1M tokens. A 200k-token context is roughly 150k words.

For Claude Opus 5's 1M-token window, the bar should be full at about 555k words. These conversions are approximate, so the developer leaves some margin below that mark.